Session content, meaning conversation content and tool outputs, passes through your worker and stays in your environment when you self-host sandboxes for Claude Managed Agents (beta). After delivery, Anthropic has no visibility into what the worker does with it, and the content is outside Anthropic's data lifecycle controls. Retaining, redacting or deleting that data in compliance with your own policies is therefore your job.